`previous_host` and `host` are the before and after values in each `endpoint_changes` entry of the `claude_desktop_deployment_configuration_updated` activity, which Anthropic's Compliance API (`GET /v1/compliance/activities`) logs for Claude Desktop deployment configuration updates. Each is a lower-case host name or IP literal, with the port included when it is not 443, and never a path or query string. `previous_host` is empty if the setting was not set earlier, and `host` is empty if the update removed it. Either is also empty when its value has no recognisable host name. The two match when another part of the URL, such as a tenant path, changed.